A build engineer named Tomasz compiles every container that his team deploys, and he wants to do the same for the pods that run Claude agent sessions on their Kubernetes cluster.

The `cma-sandboxes` Helm chart, which installs the self-hosted sandboxes of Claude Managed Agents, can run images he built in place of the published ones. He checks out the `anthropics/anthropic-cli` repository at the release's tag, `sandboxes-v<version>`, then builds both the dispatcher image and the sandbox image and pushes them under that version:

```sh
TAG=<version>   # the release's version, which is the chart's
docker buildx build -f sandboxes/dispatcher/Dockerfile -t "REGISTRY/cma-dispatcher:$TAG" --push sandboxes
docker buildx build -t "REGISTRY/cma-sandbox:$TAG" --push sandboxes/image
```

`REGISTRY` stands for his own registry. The tag matters because the chart takes its own version as the tag of both images. To finish, Tomasz names his registry in the chart's `image.registry` setting so that the cluster pulls from it.